An on-call engineer at a fitness studio chain sees errors in the logs of the class-attendance service, yet the server told Zoom that every notification succeeded. She suspects a bug. The behavior is deliberate: the service follows the meeting-events webhook example in the partner-built Zoom plugin from anthropics/knowledge-work-plugins. There, the `POST /webhooks/zoom` endpoint returns HTTP 200 even when an event handler throws an error, in order to prevent Zoom from retrying. The error is logged for investigation instead, which makes the server log the place to find handler failures.

```javascript
try {
  // switch on event and call its handler
  res.status(200).send();
} catch (error) {
  console.error(`Error handling ${event}:`, error);
  // Return 200 to prevent Zoom from retrying
  // Log error for investigation
  res.status(200).send();
}
```

A request with a bad signature is different: it gets HTTP 401 before any handler runs.